**Memo to the budget owner: controlling monthly Claude Platform spend by workspace**

You asked how we can keep each team's Claude API bill bounded. Our teams work in separate workspaces, which group usage inside one organization, and a workspace accepts two custom controls. Rate limits govern pace: requests, input tokens or output tokens per minute. Spend limits govern money by capping monthly spending. Both exist to prevent overuse and share resources fairly, and the second is the one that fits your question.

**Setting the cap.** In the Claude Console, go to `platform.claude.com/spending/spend-limits`. Under **Workspace limits**, select the workspace from the dropdown, then click **Set limit** or **Adjust limit** next to **Monthly spend limit**.

**Getting warned.** If Anthropic bills the organization directly, email alerts are available for a spending amount we choose. Click **Add notification** or **Edit** next to **Email notifications**.

**The exception to plan around.** Every organization has a default workspace, and a spend limit there might not count or stop some usage:

- Claude Console usage, such as playground
- Claude Managed Agents sessions
- Claude Code or Claude Desktop usage when a member signs in with a Claude Console account and uses the default workspace

The organization's spend limit applies to every item in that list, so it is the figure to rely on for them.

**If we use a cloud platform.** On Claude Platform on AWS and on Claude Models on Google Cloud (Anthropic managed), the default workspace has no spend limit available at all.